**Q: I want a review pass on subagent results in my Claude API agent. Does that need its own reviewer loop with separate code?**

Not in the Python orchestration mode example, a Claude API agent that fans work out to parallel subagents. Its fan-out runs in two waves over one code path. After the first wave has completed the subtasks, a second wave of verifier agents goes through the same `run_subagent` loop, and only the prompt differs: each verifier is told to try to refute one result.

The verdict does not replace the result. The orchestrator, meaning the main loop that called the `Workflow` tool, gets every original result together with its verdict and weighs the two against each other. Budget for it, since fan-out multiplies token usage and each verifier is another subagent conversation.